Priya is writing a bot that shows a recorded yoga routine as its camera picture in a Zoom session. She is unsure whether to hook up the video before entering the meeting or after the bot is inside.

The video bot example in the Zoom plugin's Windows Meeting SDK guide (partner-built/zoom-plugin in anthropics/knowledge-work-plugins) does it before. Once `CreateMeetingService(&meetingService)` has run, the code creates the custom video source, an `IZoomSDKVideoSource` implementation that acts as a virtual camera. It gets the helper from `GetRawdataVideoSourceHelper()`, registers the source with `setExternalVideoSource`, and only afterward calls `Join`.

```cpp
CreateMeetingService(&meetingService);

// Create video source BEFORE joining
videoSource = new ZoomSDKVideoSource("Big_Buck_Bunny.mp4");
IZoomSDKVideoSourceHelper* helper = GetRawdataVideoSourceHelper();
helper->setExternalVideoSource(videoSource);

// ... configure joinParam and set the event listener ...
meetingService->Join(joinParam);
```

With this order, the registered video is the bot's "camera" when it joins.